**Reply to a proposal: inventory assistant on Claude Managed Agents**

Thanks for the draft. Since Managed Agents is a beta feature (header `managed-agents-2026-04-01`), I checked your three open items against what it supports.

*The warehouse MCP server.* You proposed putting a public address on it so that the agent can call it. That is not the only route. Managed Agents connects to remote MCP servers that expose an HTTP endpoint, and it reaches private ones through MCP tunnels. The warehouse server can stay private behind a tunnel, while the supplier's catalog server, which already has an HTTP endpoint, fits the remote case. Servers are declared on the agent through the MCP connector.

*The catalog server's transport.* You listed it as a blocker because it speaks only SSE. It does not block launch: SSE is deprecated, yet servers limited to it keep working through an automatic fallback. For the warehouse server, which we maintain ourselves, please implement streamable HTTP, the transport an MCP server should support here.

*Telling the agent about a stock freeze mid-session.* A `system.message` event suits this, with two cautions. First, the privileged system-level context it appends holds for the accompanying turn and for every later turn, so word the notice with its end time instead of expecting it to lapse after one reply. Second, not every model accepts the event. On an unsupported primary model the API rejects it with `model_does_not_support_mid_conversation_system`, so confirm support before we settle on a model, and handle that rejection in the client.